A `thread` field in Claude API code comes with a few conditions worth knowing. What it refers to lasts for a limited time, and certain other features can't be used together with it. The SDKs offer helpers for it. The feature behind this field is called message threads on the Claude Platform.